Henrik's hotel concierge system includes a small agent for spa bookings. It is a page of instructions about treatments and procedures plus a few API calls. He wonders whether it needs to exist as a separate agent.

The audit in Anthropic's single-agent-loop-kit gives every agent one of five verdicts: `main`, `fold`, `merge:<other>`, `as-tool` or `keep`. Henrik's spa agent fits `fold`, which is the default. That verdict applies when the subagent is a prompt (procedure, domain knowledge) plus some API calls, and nothing about its work needs a separate context. A folded subagent becomes a skill, tools, or both, in the main agent. The condition matters: if the spa agent's work did need its own context, `fold` would not be the fit.